**I'm writing a parser for the response. What comes back after a service account is successfully added to a workspace?**

The Claude API's beta Create Service Account Workspace Member endpoint (`POST /v1/organizations/workspaces/{workspace_id}/service_accounts`) returns a `BetaServiceAccountWorkspaceMember` object. An example 200 response, with placeholder strings for the IDs, looks like this:

```json
{
  "created_by_actor_id": "created_by_actor_id",
  "implicit": true,
  "service_account_id": "service_account_id",
  "type": "service_account_workspace_member",
  "workspace_id": "workspace_id",
  "workspace_role": "workspace_admin"
}
```

Six fields appear in it: `created_by_actor_id`, `implicit` (`true` in this example), `service_account_id`, `type`, `workspace_id` and `workspace_role`. The `type` field reads `"service_account_workspace_member"`, and the `workspace_role` shown is `"workspace_admin"`, one of the four roles that the endpoint can assign.